**I assumed the lead in a Claude Code agent team would always run until every task was done, but mine announced it was finished with work still open. Is that possible?**

It is possible. In agent teams, which are experimental in Claude Code, the lead is the session that assigns tasks to teammates and synthesizes their results, and it can stop early by deciding the team is finished before all tasks are actually complete. Early stopping isn't only a teammate problem. The fix is simple: when the lead wraps up while tasks remain incomplete, tell it to keep going. A plain message to the lead saying so is the remedy.